Thinking on the Claude API is the reasoning Claude does before it answers, and it carries no price of its own. Every token Claude spends thinking is charged as an output token at the model's normal output rate. That holds whether the response displays the thinking or keeps it out of view. When the API returns a summary of the thinking, the work of writing that summary is free.